**Following the usual setup, my next step is "Generate environment key" in the Console. Same step on Claude Platform on AWS?**

Skip it there. A Console-generated environment key, the `sk-ant-oat01-...` credential normally stored as `ANTHROPIC_ENVIRONMENT_KEY`, doesn't work against the AWS endpoint. Self-hosted Claude Managed Agents environments are supported on Claude Platform on AWS, with AWS credentials in place of that key.

Your worker can authenticate in either of two ways: AWS IAM (SigV4), or an API key generated in the AWS Console. Then attach the managed policy `AnthropicSelfHostedEnvironmentAccess` to the principal that the worker runs as.

One limit to know before you build: on this platform, memory stores cannot be attached to sessions on self-hosted environments, and the attempt is rejected at session create.